# Handover checklist: taking over a self-hosted Claude Managed Agents cluster on GKE

You've inherited a Google Kubernetes Engine (GKE) cluster that runs the `cma-server` and `cma-sandboxes` Helm charts. Three deadlines may already be running, so work through this list first.

**1. When does the charts' environment key expire?** The dispatcher, which polls the server for work, uses this key. Look up its expiry:

```bash
kubectl -n cma describe secret cma-environment
```

Don't assume that a background job refreshes it. A new key reaches the Secret only when someone runs the server chart's `helm upgrade` while the key expires within 60 days.

**2. When was the dispatcher's certificate issued?** It lasts 825 days, so ask the previous owner for the date. Before it expires, repeat the `openssl` command and the two `kubectl` commands after it from the install step "Create the sandboxes' namespace and certificate." Finish with `kubectl -n cma rollout restart deployment/cma-dispatcher`.

**3. Is the Agent Sandbox `v1alpha1` API still in use?** Start with the cluster's stored versions:

```bash
kubectl get crd sandboxes.agents.x-k8s.io -o jsonpath='{.status.storedVersions}'
```

Run it again for `sandboxclaims`, `sandboxtemplates` and `sandboxwarmpools`, adding `.extensions.agents.x-k8s.io` to each name. Then, for every environment, run `helm get manifest cma --namespace cma` with that environment's release and namespace, and note the `SandboxTemplate` object's API version.

**4. Are automatic upgrades held?** If item 3 turned up `v1alpha1` and the cluster is older than 1.36.3-gke.1767000, GKE serves `v1alpha1`. Hold upgrades first, and move to `v1beta1` second. On 1.35 the maintenance exclusion is `no_minor_upgrades`. On a 1.36 patch before 1.36.3-gke.1767000 it is `no_upgrades`, and GKE limits how long that one can last. Write down the exclusion's end date, because the move has to be complete by then. Newer GKE versions follow different paths.